**Q: Joined the team last week and got asked to hill-climb our Claude-powered classifier. There's an eval somewhere in the repo, but honestly it seems quicker to code my own runner. Any reason not to?**

Search the repo first. Hill-climbing, the loop of changing the app and re-running a fixed eval, needs the transcript, `model`, `usage` and grade saved for every case, and the codebase may already contain a runner or wrapper for this eval that persists those fields. Build something new only after that search comes up empty. Then run the eval once to confirm that it works and to see the shape of its output. If a recent results file is handy, you can work from that file instead of doing a fresh run.